**Comparing the agents in Serval**

Serval, a service management platform on Claude Marketplace, describes three kinds of AI agent in its listing. They differ in what they respond to and in what they produce.

| Agent | What it responds to | What it does |
|---|---|---|
| Catalyst | An admin's plain-language description of an automation | Drafts a code-based workflow for the admin to review and publish |
| Help desk agent | An employee request in Slack or Microsoft Teams | Resolves the request with approved, published workflows only |
| Background agents | Issues in the customer's environment | Find the issues, trace root causes, and draft remediations |

Catalyst is the agent that Serval identifies as powered by Claude, and it faces administrators. Its output is a draft, so the admin remains the person who reviews and publishes the workflow.

The help desk agent faces employees. Serval says that password resets, MFA (multi-factor authentication) resets, and access requests are handled in chat, where employees already work, without a human in the queue. The agent's reach is limited to workflows that admins have approved and published.

Background agents are aimed at an earlier point in a problem's life. According to Serval, their purpose is to fix problems before they become tickets. As with Catalyst, the listing uses the verb "draft" for their output: they locate an issue, follow it to its root cause, and draft a remediation.